**`defer_loading` in the browser use tool**

`defer_loading` is a per-member field in the `configs` object of the Claude API's `browser_toolset_20260801` entry. It controls whether the toolset's definition is deferred for tool search, and its default is `false`. Every enabled member must resolve to the same value, so it cannot be `true` on some enabled members and `false` on others. If the four optional members (`file_upload`, `javascript_exec`, `read_console`, `read_network`) remain disabled, deferring the toolset requires setting `defer_loading` on the other 27 members.